**`model` as an object when upgrading an agent**

`model` is the agent field that you update to adopt a new Claude model in Claude Managed Agents (beta). Send it as an object containing the new model's ID and each setting you've decided on, such as `effort`, `speed`, or `inference_geo`. An update to a new model replaces the whole value, so omitted settings reset. Prompt edits and advisor changes (the advisor is a second model the agent consults) belong in that same update. In Python, the object looks like this:

```python
model={
    "id": "claude-opus-5-6",
    "effort": "medium",
    "inference_geo": "us",
}
```